**`data_residency.default_inference_geo` in Update Workspace**

`default_inference_geo` is a field of `data_residency` in Update Workspace (`POST /v1/organizations/workspaces/{workspace_id}`), a method of the Claude API's beta organization API. It sets the inference geo that applies when requests omit the parameter, and its values are `"global"` and `"us"`. The chosen default must be a member of `allowed_inference_geos`, the Workspace's permitted geos, unless that field is `"unrestricted"`.

```json
{
  "data_residency": {
    "allowed_inference_geos": ["us"],
    "default_inference_geo": "us"
  }
}
```